**Authenticating a workspace role change and labeling its body**

A curl call that changes a member's role with the Claude API's beta Update Workspace Member endpoint presents an API key and declares the format of its body. In Anthropic's sample call, the key is read from the `ANTHROPIC_API_KEY` environment variable and passed as a bearer token, and the body is marked as JSON. The headers that do this are:

```
Authorization: Bearer $ANTHROPIC_API_KEY
Content-Type: application/json
```